Gross Profit, as defined by the 3-statement-model skill's formula reference in Anthropic's anthropics/financial-services repository, must be calculated from Net Revenue and not from Gross Revenue. Net Revenue, also called "Net Sales" or simply "Revenue" on most financial statements, is Gross Revenue less returns, allowances and discounts. Cost of Revenue means the direct costs attributable to producing the goods or services sold. The stated reason for the rule is that Gross Revenue overstates true top-line performance.

```
Net Revenue - Cost of Revenue = Gross Profit
```